**Q: Three of the `using` lines in a C# file I inherited contain the word "Beta". Can I delete two of them as duplicates?**

They aren't duplicates, so remove one only if the file uses nothing from it. The Anthropic C# SDK for the Claude API splits these beta pieces into separate namespaces with different contents:

```csharp
using Anthropic.Models.Beta;          // shared beta constants
using Anthropic.Models.Beta.Messages; // beta request and response types
using Anthropic.Helpers.Beta;         // beta helper utilities
```

Shared beta constants are kept in `Anthropic.Models.Beta`. The request and response types for `client.Beta.Messages.*` calls, such as `BetaMessage`, are in `Anthropic.Models.Beta.Messages`. Helper utilities, including the `BetaToolRunner` that automates tool execution loops, are in `Anthropic.Helpers.Beta`. A file that touches all three kinds of thing has a reason for each line.